Someone looking for finance and business analytics examples that use Claude's Skills, for instruction in building and deploying a skill of their own, or for code intended to be adapted and used right away will find each of these promised in one Anthropic guide. The Claude Skills Cookbook presents them as its key features, together with progressive disclosure, its term for loading a skill only when that skill is needed.